An operations engineer has a check that asks an inventory server for permission before his agent runs any tool. He wonders what happens if the server never answers: does the action slip through?

In the Claude Agent SDK, that check is a `PreToolUse` hook, a callback that runs before a tool call. If it exceeds its timeout, Claude Code blocks the tool call.

What Claude hears depends on his other hooks. When all of them returned nothing or only an `allow` decision, Claude Code tells Claude that the hook didn't respond before its timeout, and the turn continues. When another hook had already denied the call, Claude still receives that hook's reason, and the timeout text can follow it.

Claude Code versions before v2.1.210 reported the timeout as a user rejection instead. For a slow server, he can raise `timeout` on the hook's `HookMatcher`.